An internal tools project should not be able to consume everything that a Claude Platform organization is allowed. Placing the project in its own workspace makes two caps available: one on how much it spends each month and one on its rate of API use. These are the workspace's spend limit and rate limits. Neither gives the project more than the organization has, since a workspace cap only restricts usage to a level below the organization's own limits.